**Q: Is there any session state where I shouldn't bother requesting the transcript yet? Claude Compliance API, cloud sessions.**

Hold off while `status` is `pending`. A remote session has that status during provisioning and has no transcript at that point, so `GET /v1/compliance/apps/sessions/remote/{session_id}/messages` returns 404 for it until provisioning completes. Come back to the session after its status has changed.

The remaining values are `active`, `paused`, `archived` and `failed`. Deleted sessions are never returned, so no status represents them. New statuses can ship over time, so pass through any value you don't recognize. The remote session endpoints are available only to Claude Enterprise organizations, and some product coverage is in beta.